**Skill list for the Workflow Builder for GoHighLevel plugin?**

The Workflow Builder for GoHighLevel plugin in the Claude marketplace includes eight skills:

- audit-automation checks a workflow for mistakes and gives fixes.
- change-automation edits an existing workflow.
- check-automation-results shows how a workflow performs.
- design-automation builds a workflow from a plain description and saves it as a draft after approval.
- explain-automations lists workflows and explains one in plain words.
- more-gohighlevel-tools reads or changes parts of GoHighLevel other than workflows.
- publish-automation puts a workflow live or takes it off.
- trace-contact finds out what happened to one person in a workflow.

The plugin also includes the Makebox Ghl connector, which connects to mcp.makebox.ai.